A help-desk tool for a bicycle shop runs on Claude Fable 5.1. Its developer prefers to write her own summaries of long chats. Her first attempt shortened old messages but kept recent assistant turns, whose thinking blocks then failed the Claude API's prefix check. That check passes a thinking block only while everything before it is unchanged.

One approach to client-side compaction, meaning shortening the history in your own code, avoids this. Replace the whole history with one summary message plus the new user turn, and include nothing else.

Because no thinking blocks carry over, nothing is left to fail the check. The model thinks afresh on the compacted conversation. For the bicycle shop, the next request holds a summary of the repair discussion and the customer's latest question, with none of the earlier assistant turns.